**Sazabi: an overview of the platform**

Sazabi is an AI-native observability and security platform that appears in the Claude marketplace. Observability, in software operations, means being able to understand what a running system is doing from the data it emits. The marketplace listing summarizes the purpose of Sazabi's connector for Claude in three activities: searching production logs, investigating reliability and security issues, and getting root causes, all without leaving Claude.

The listing describes the platform's work as a sequence of three stages. First comes collection: Sazabi ingests logs and traces from across a user's stack. A log is a record of events written by software, and a trace follows a request as it passes through a system. Second comes detection: Sazabi says it spots bugs, outages and unusual activity automatically, with no monitors to set up. Third comes investigation, in which the platform examines what it detected in order to find the root cause, meaning the underlying reason for a problem rather than its visible symptom.

Collection depends on where the data lives. According to the listing, Sazabi connects to 80+ log sources. Six of them are named there: Vercel, AWS, GCP, Cloudflare, Supabase and OpenTelemetry. These six are given as examples from the larger set, so they are not the complete list of supported sources.